**Finding more MCP servers**

A person who has connected the Filesystem Server to Claude Desktop has tools for reading, creating, moving and searching files, and may want to see which other servers are available. Published servers for the Model Context Protocol (MCP) can be browsed in one place for that purpose. That place is the MCP Registry, and its address is https://registry.modelcontextprotocol.io/.